The `resources` array of `$client->beta->sessions->create` can hold more than one `github_repository` entry, which mounts several GitHub repositories on a single Claude Managed Agents (beta) session. Every entry specifies its own `url`, `mount_path` and `authorization_token`. The PHP SDK array below places one repository at `/workspace/frontend` and another at `/workspace/backend`.

```php
$resources = [
    [
        'type' => 'github_repository',
        'url' => 'https://github.com/org/frontend',
        'mount_path' => '/workspace/frontend',
        'authorization_token' => 'ghp_your_github_token',
    ],
    [
        'type' => 'github_repository',
        'url' => 'https://github.com/org/backend',
        'mount_path' => '/workspace/backend',
        'authorization_token' => 'ghp_your_github_token',
    ],
];
```